Which credential leaves a given shell when you use the Claude SDK or the `ant` CLI? Check the environment. If an API key variable is set there, the key is chosen over any exported token. If no key is set but a token has been exported, that token goes out on every call from the shell, no matter which `ant` profile happens to be active. The variable that wins is `ANTHROPIC_API_KEY`, and the one that takes effect only after you unset it is `ANTHROPIC_AUTH_TOKEN`.

```bash
unset ANTHROPIC_API_KEY
```